Grades for a grant-proposal outliner are kept in one table. When reviewers want to read what Claude wrote, a helper script calls the app again and saves fresh text next to the old grade. A reviewer notices a strong outline sitting beside a failing score.

The text and the grade came from different model calls, so the pairing explains nothing. In an eval for a Claude app, each case must carry four things, all from the same call:

- the full transcript
- `usage`
- cost
- the grade

The layout is flexible. A team that likes its existing results format can keep it, and `.claude/hillclimb/<flow>/baseline/` is only the default for a fresh start. The fix for the outliner is to save transcript, `usage`, cost and grade together when the case is run, and to drop the helper that regenerates text.